**How do I tell when a federation rule was switched on for a workspace?**

*Experienced with the Compliance API, but unsure whether to look at the rule's "updated" event for this.*

Use the dedicated workspace types. In the activity feed (`GET /v1/compliance/activities`), enabling a federation rule for a workspace is recorded as `platform_federation_rule_workspace_added`, and disabling it for a workspace is recorded as `platform_federation_rule_workspace_removed`.

Changes to the OIDC federation rule itself, the object that lets tokens from a federation issuer authenticate as a service account, user or OAuth app, appear as `platform_federation_rule_updated` and `platform_federation_rule_archived`.

```
GET /v1/compliance/activities?activity_types[]=platform_federation_rule_workspace_added&activity_types[]=platform_federation_rule_workspace_removed
```